**Q: I'm new to load testing with the MCP Inspector. When I give it a list of step levels, are those numbers parallel calls or calls per second? And why did it reject my `--load-concurrency`?**

By default the numbers are parallel calls. The `--load-step-by` flag decides what each stage's level sets in a stepped or ramped run (`--load-steps` or `--load-ramp`), and it takes two values:

- `concurrency`, the default, makes the level the number of calls in flight. In this mode `--load-concurrency` is refused, which explains your error.
- `rate` makes the level the number of calls started per second, over a fixed pool of `--load-concurrency` workers. In this mode `--load-rate` is refused.

To step through per-second rates, add `--load-step-by rate` and use `--load-concurrency` to size the worker pool.